**The version endpoint for a waiting version**

```
GET /v1/organizations/plugins/{plugin_id}/versions/{version}
```

This Claude Enterprise Plugins API endpoint looks up one version, and it is the right read for a version that is stored but waiting for its content scan, normally the newest one. The plugin object is not a substitute. Its `content_scan` (`contentScan` in Java and PHP, `ContentScan` in C# and Go) does not describe the waiting version. Its `updated_at` (`updatedAt` in Java and PHP, `UpdatedAt` in C# and Go) might not change when that version is stored.